# Annotated log: five refresh failures in a Linked billing service

These illustrative log lines come from a back end that refreshes customer OAuth tokens at `auth.claude.com` for Linked billing, part of the Claude Platform OAuth beta. Each note gives the correct reaction.

```text
A  429  retry-after absent
B  503  retry-after present, top-level "type": "error"
C  503  retry-after present, no top-level "type": "error"; second send: no answer
D  invalid_scope
E  unauthorized_client
```

**A.** Nothing was revoked. With no `retry-after` header to obey, the service backs off on its own schedule and sends the same refresh token again. Had the header been there, its value would be the minimum wait.

**B.** Both marks of a refusal are present, so nothing was revoked. The service waits at least the `retry-after` time and resends.

**C.** One mark is missing, so this counts as an ordinary `5xx` in which the refresh might have worked. The service was right to send once more at once. That second attempt helps only if it brings new tokens, which the service would store and use exclusively. It brought no answer, so this refresh token is never sent again: the service stops refreshing the customer and links them again.

**D.** Either the request carried a `scope` parameter, which a refresh must omit, or `billing:attribution` was removed from the app. Fix whichever applies and resend, since nothing was revoked.

**E.** Read `error_description`, which usually names the cause, such as a missing default workspace or `offline_access` no longer on the app. Fix it and resend. If the operator service account was changed or archived, though, every refresh of a working token gets this error and resending can't help.